**How do we test when we're only allowed to bill customers?**

*Anthropic limited our organization so that every model request has to bill a linked customer. Can we link a profile to our own org and try things out?*

Yes, as long as your OAuth app's status is **Testing**. In Linked billing, a beta feature of Claude Platform OAuth, an organization limited to billing customers can bill a user profile (the record that stands for a customer) linked to the organization that owns the app during that status.

Under any other app status, the Claude API refuses those same requests with `linked_billing_required`. The limit's other rule on profiles is that only those with `access_type` set to `passthrough` can be billed.